**The four collections of the MongoDB Atlas fraud-review agent**

`transactions`, `transaction_decisions`, `audit_events` and `mandate_receipts` are the MongoDB Atlas collections that hold the state of the Claude Cookbook fraud-review agent, which runs on Claude Managed Agents.

- `transactions` is the operational record, where each case advances from pending to approved or rejected.
- `transaction_decisions` holds the verdicts, which are immutable.
- `audit_events` is an append-only trail of events.
- `mandate_receipts` powers double-spend detection.

All four live in the same cluster that the agent uses for retrieval.